**If I change one multiagent setting on my agent, do I have to resend all the others?**

Not when both sides use the `multiagent_20261001` type. In Claude Managed Agents (beta, header `managed-agents-2026-04-01`), the `multiagent` block lets an agent hand work to other agents, as subagents or in dynamic workflows. If the block already stored on the agent and the block in your update are both `multiagent_20261001`, the API merges your update into what is stored. Any setting you leave out keeps its stored value. That holds at the top level of the block and also one level down, inside `subagents` or `workflows`. For example, an update that mentions only `workflows` leaves the stored `subagents` setting untouched.